# Questions and answers: interruptions and control in Claude Agent SDK runs

*What happens if I interrupt a single agent?*
The turn restarts. A single agent is one agent working step by step, with Claude deciding on each turn what runs next.

*Do subagents change that?*
They do not. Subagents are workers spawned by a lead agent, and Claude still makes the turn-by-turn choice of what runs. Because the plan lives only in Claude's context, interrupting the run restarts the turn and the work begins from scratch.

*How does a dynamic workflow differ?*
A dynamic workflow is a Claude Code feature (v2.1.154 or later) in which Claude writes a JavaScript orchestration script and the runtime executes it. The script decides what runs next. A workflow run is resumable within the same session.

*What does resuming look like in practice?*
If a stage fails mid-run, for example when an agent exhausts its structured-output retries, Claude typically relaunches the workflow. Agents that already completed return cached results, so the retry mostly redoes the failed stage, and the cost rises accordingly.

*Is interruption the only weakness of subagents on long jobs?*
Context is another. Every worker's result returns to the lead agent's context, an arrangement that holds up for four delegations and breaks down at four hundred.

*Can I resume a workflow in a new session?*
Resumability applies within the same session. Separately from resuming, the script is a file that can be saved and run again.